The `anthropic_compliance_settings` resource of the Anthropic Terraform provider has a documented example that turns on the Compliance API for the organization. The example labels the resource `example_compliance_settings` and sets just one argument, `state`, to an object whose `enabled` attribute is empty:

```terraform
resource "anthropic_compliance_settings" "example_compliance_settings" {
  state = { enabled = {} }
}
```